Media-erasure is the retained-data IAM role through which Anthropic permanently deletes object versions in a Claude Enterprise Frontier Safeguards (EFS) Amazon S3 bucket. It lists `media/`, deletes versions under that folder and does nothing else. The maintenance role has a wider reach but a gentler delete: it reads, writes and soft-deletes objects under `slab/`, `media/` and `slab-manifest/`, and it never removes an object version. These folder names refer to the top of the bucket, and every grant and rule for retained data also applies under `safeguards-data/`.